Stand-ins replace operations that would write to real systems during an eval, and they should be tested before a model starts calling them. Invoking each write stand-in directly, with no model involved, and confirming that nothing real changed provides that test. Anthropic's single-agent-loop-kit asks for this one model-free run of every new runner in its Baseline step, so the later probe run does not become the stand-ins' first use.